**Which agreement covers HIPAA-ready use of Anthropic's commercial products?**

A commercial customer using Claude through an Enterprise plan, through Claude in Microsoft Foundry, or through Anthropic's own first-party API may want those HIPAA-ready services under a formal agreement. Coverage comes with conditions: certain configuration requirements apply, and some features and integrations are limited. The document that provides this coverage and sets these terms is Anthropic's Business Associate Agreement (BAA).